**Flag, variable or setting for plain-text rendering in Claude Code**

Someone who wants plain-text rendering in the Claude Code CLI has three options and needs only one of them. They can add `"axScreenReader": true` to their settings, set the environment variable `CLAUDE_AX_SCREEN_READER=1`, or pass a flag on the command line by running `claude --ax-screen-reader`. Each route switches on the same opt-in feature, built for screen reader users and known as screen reader mode.